**Worked Example: Counting the Remote MCP Tools by Prefix**

The Claude marketplace listing for Remote MCP, the connector for Remote's employment infrastructure, names 24 tools. Every name begins with one of two prefixes, `get_` or `list_`. This exercise works out how the tools divide between the prefixes, one subject at a time.

**Personal and banking data.** Five names use `get_`: `get_personal_information`, `get_home_address`, `get_emergency_contact`, `get_default_bank_account`, and `get_employee_personal_info`. One uses `list_`: `list_bank_accounts`. The running count is 5 and 1.

**Time off and calendars.** The `get_` names here are `get_employee_time_balance`, `get_timeoff_leave_policies_summary`, `get_employee_timeoff`, and `get_work_calendar`. The `list_` names are `list_employee_timeoffs`, `list_paid_timeoff_days`, and `list_employee_holidays`. Adding four and three brings the count to 9 and 4.

**Expenses and contractor invoices.** This group divides in half. `get_employee_expense_stats` and `get_contractor_invoice` fall on one side, and `list_employee_expenses` and `list_contractor_invoices` fall on the other. The count is now 11 and 6, or 17 tools.

**The remainder.** Seven tools are left. Payroll accounts for four of them, two under each prefix, and career development and documents account for three, all under `list_`.

**Result.** The Remote MCP listing has 13 tools that begin with `get_` and 11 that begin with `list_`, which sums to 24. No third prefix appears among the names.